# Questions about unfinished and failed work in tool blocks

These answers cover the Claude API's beta Messages endpoint (`POST /v1/messages`).

**Can a tool report progress before it finishes?**
Yes, within limits. A `tool_result` with `status: "running"` leaves the call open for more results in later `user` messages. The tool must be a custom tool defined in the request, the model must have called it directly and not from code execution, and the request has to declare `wait_20261101`.

**What ends a tool call?**
A `status` of `completed` or `failed` does. Omitting `status` also ends it: as `failed` if `is_error` is true, otherwise as `completed`.

**Should a failure set both `status: "failed"` and `is_error: true`?**
No. They mean the same thing, and the two fields cannot appear together.

**How does a failed web search appear?**
The `content` of the `web_search_tool_result` block is an object of type `web_search_tool_result_error`. Its `error_code` is `invalid_tool_input`, `unavailable`, `max_uses_exceeded`, `too_many_requests`, `query_too_long` or `request_too_large`.

**Where does a cancelled browser download go?**
It goes in `state_changes`, an optional array on the `browser_state` block that a non-error result for a browser toolset member call can include. The array holds between 1 and 200 items covering opened tabs and downloads that started, completed or failed; cancellation is reported as a failure. When none of these happened, omit the field instead of sending `[]`.

**How is a download tracked over several calls?**
Its completion is reported under the `download_id` used in its `download_started`. If it begins and finishes in the same call, the completion stands alone, since each result permits one state change per `download_id` at most.